**`issuer` and `code_challenge_methods_supported` checks in MCP**

`issuer` and `code_challenge_methods_supported` are the two values in authorization server metadata that a Model Context Protocol (MCP, version 2026-07-28) client must check in the OAuth flow for HTTP transports. `issuer` must be identical to the issuer identifier used to build the metadata URL; otherwise the client must not use the document. `code_challenge_methods_supported` must be present; if it is absent, the client must refuse to proceed, because the authorization server doesn't support PKCE, the code challenge and verifier mechanism.

```json
{
  "issuer": "https://auth.your-server.com",
  "code_challenge_methods_supported": ["S256"]
}
```

The example shows only these two fields.